Program manager Sunil is drafting a brief for his risk lead on how the company will oversee Claude use. His first version is a list of settings with no names beside them, and he cannot tell which item might delay launch.

Visibility planning for a Claude Enterprise rollout works from three pieces: conversation content (the Compliance API), operational telemetry (OpenTelemetry export), and retention (how long content is kept). For each piece, Sunil writes down the company process it plugs into and the person who owns that process. Any piece with no existing process means building a review process from scratch. He flags that piece before rollout, because those take the longest to stand up.

The rest of the brief gives his recommended retention window with the policy it matches, his Compliance API recommendation with the name of its reader, and where telemetry lands.